The "Fast Decision Tree" in the Zoom plugin's REST API runbook (Anthropic's knowledge-work-plugins repository) links three symptoms to likely causes. A 401 or invalid token error points to the wrong OAuth flow, an expired token, or a scope mismatch. 404-like behavior points to a wrong endpoint path or version, or a wrong resource ID. Spikes of 429 responses point to a missing backoff or queue strategy.